A CLI or desktop app may not know in advance which port it will listen on for its OAuth callback. With signing in with Claude, a beta feature, the developer registers a redirect URI with `*` in the port position, for example `http://localhost:*/callback`, and the app sends the actual port in `redirect_uri`. The host can be `[::1]`, `127.0.0.1` or `localhost`, and the client type does not matter. These addresses are called local redirect URIs.